**Cowork runs code in a VM on the user's machine. Is that a blind spot for our endpoint security tooling?**

It doesn't have to be. For local Claude Cowork sessions, where code runs in an isolated virtual machine on the user's computer, admins can run the organization's endpoint detection and response (EDR) sensor inside that VM. Activity in the VM then reports to the same console your security team already works from.

Two limits apply. The capability is in beta, on macOS and Windows. It also covers local sessions only, so Cowork sessions in the cloud, which run on Anthropic's infrastructure, aren't included.